**Sending a message from a Zoom chatbot**

To send a chatbot message through the Zoom Chatbot API, an integration makes a POST request to the messages path, relative to the base URL `https://api.zoom.us/v2`:

```
POST /im/chat/messages
```

This is one of four operations listed in the Chatbot endpoint inventory of the Zoom plugin, a partner-built Claude plugin in Anthropic's `knowledge-work-plugins` GitHub repository. The inventory, which mirrors the official Zoom API Hub OpenAPI document, identifies the operation as `sendChatbot`.